**Following up on a Claude Code background session**

Whether you can reach a background session as your most recent Claude Code conversation comes down to whether it is done. Once it has finished, Claude Code will open it; while it is still running, Claude Code will not. This rule applies on v2.1.257 or later and governs the `--continue` flag, as used in this non-interactive call:

```bash
claude -p "Generate a summary of all issues found" --continue
```